Mei runs operations for a furniture importer, and her administrator has just connected the company's shared Gmail account to Claude Tag. She is drafting a note to the team and wonders whether she needs to explain some activation step that each person must perform before asking Claude about supplier emails.

She can leave that step out. In a channel where the Claude Tag Google connector is on, a new thread picks up the connector by itself, and this holds for Google Drive and Google Calendar as well as Gmail. A buyer can open a fresh thread and ask Claude about a supplier's email straight away, provided the connected Google account can see it.

Her note should still mention one exception. Threads that were already running don't work this way: in those, the person asks Claude to use the service by name, for example by saying to use Gmail.